**Does the Claude Agent SDK read every skill in full at startup? And what decides where it looks?**

No, loading happens in two stages. After the filesystem settings load, the SDK discovers only skill metadata at startup, scanning user and project directories. A skill's full `SKILL.md` content is loaded later, at the moment Claude invokes that skill.

The places it searches are governed by the setting sources option, which is spelled `settingSources` in TypeScript and `setting_sources` in Python. This Python configuration loads skills from both the user and project locations:

```python
options = ClaudeAgentOptions(setting_sources=["user", "project"])
```

The TypeScript equivalent is `settingSources: ["user", "project"]` inside the `options` object you pass to `query()`.